A book club organizer pastes eight review links and asks for a digest, but only five get read. The app's developer suspects an outage, then notices the cap in the Messages API tool definition:

```json
{ "type": "web_fetch_20250910", "name": "web_fetch", "max_uses": 5 }
```

The Claude API's web fetch tool reports the reason in the `error_code` of each failed `web_fetch_tool_result` block, and three codes separate a cap from a rate problem or a fault:

- `max_uses_exceeded`: the maximum number of web fetch uses was exceeded.
- `too_many_requests`: a rate limit was exceeded.
- `unavailable`: an internal error occurred.

The remaining links here show `max_uses_exceeded`, so raising `max_uses` is the remedy. All three codes come inside an HTTP 200 response. On Claude Managed Agents, the web fetch tool has no `max_uses` setting.